An operations director wants to know what she will actually hold in her hands after asking Claude to reach the plant's decade-old ERP. The custom-connector skill in Anthropic's Claude for Manufacturing plugin works down a seven-tier access ladder: vendor MCP server, community MCP server, scoped API wrapper, read-only database view, Zapier bridge, screen automation, and scheduled export. Its main deliverable is a working connection at Tiers 1–6 or an export specification at Tier 7. The skill also lists a tier decision record, a field mapping document, a credential and scope record (what access was granted, to what, read or write), test results against real customer data shown back to the user, and a failure-mode note. The skill produces artifacts and does not host infrastructure, so an engineer, a DBA or IT deploys what it writes.